A ticket titled "certificates for Claude" at a solar-panel installer gets closed the moment the team's homemade signer is accepted. The plan is for Claude to query the installation-quote tools, and nobody has looked at the certificate that the signer later produced for the server.

The ticket was closed early. With an MCP tunnel in Claude Enterprise, a successful upload doesn't prove that a certificate authority (CA) meets every requirement; an intermediate CA, for example, goes through without an error. The team should therefore also check any server certificate issued from that CA. It must be signed directly by a CA active on the tunnel, be within its validity period, use SHA-256 or stronger, carry an `AuthorityKeyIdentifier` matching the CA's `SubjectKeyIdentifier`, and cover the route hostnames in its Subject Alternative Name.